A new hire on a bicycle-share operator's internal tools team inherits a ticket that reads, in full, "pull staff records from the Claude courses." She doesn't know where those courses live or what one record stands for.

The courses are on Claude Academy, Anthropic's site at academy.claude.com that teaches how to use Claude. The unit of data is the enrollment: one member's record in one course. A dispatcher who takes three courses therefore has three enrollments. The Admin API lists them for Claude Enterprise organizations, except those with HIPAA readiness enabled, and returns each as an object whose `type` is `academy_enrollment` and which has its own `id`. Trimmed to a few fields, one looks like this:

```json
{
  "type": "academy_enrollment",
  "id": "acen_01HXYZABCDEFGH",
  "course_id": "acco_tk9do23ky8ac",
  "course_title": "Claude Code 101"
}
```

The object's `actor` field identifies the member, and its `status` field gives the state of the course.